**From shaping work to machine tools: the reasoning behind Datadog's Temper**

Flow, for an engineer, once meant a direct relationship between intent and code. Sesh Nalla, VP of engineering at Datadog, argues in a July 2026 claude.com article that agents change this: "You're no longer writing the code; you're shaping the work." The engineer decides what the agent should see, what tools it should have, what success means and how failure should be detected. Nalla likens this to everyone being "promoted three levels up into the management chain," a role that engineers didn't sign up for.

Longer sessions add a second strain. With approaches like Claude Managed Agents, Datadog's sessions ran longer, sometimes for days, and each agent invented its own tools, glue code and conventions. The agents grew significantly more useful, yet they needed humans to bridge agent execution and tools designed for humans.

Nalla's answer borrows from manufacturing. Machine tools are the jigs, fixtures, gauges and mills that produce precise, repeatable parts, and they were the breakthrough of industrialization because parts became composable, inspectable and replaceable. He describes Temper as Datadog's attempt at a universal machine tool for agentic systems: the smallest kernel required for agents to build what they need safely and precisely.

In practice, agents hand Temper specifications instead of application code. The kernel reads each one, verifies it through four layers of analysis, and deploys the running system it describes. Since a single artifact is both proved and executed, the article says, there is no drift between what was verified and what is running.